Cardiovascular and death events, medical device incidents including malfunctions, laboratory test abnormalities and overdose of the study intervention may be reportable in a trial without having been covered by earlier adverse event headings. Oncology trials often capture secondary malignancies as well. A protocol lists such events, which merit reporting to the sponsor, study leadership, IRB (Institutional Review Board) and regulatory agencies, under 8.3.8 Events of Special Interest in FDA-Clinical-Protocol-Template.md from the clinical-trial-protocol skill in anthropics/healthcare. Where none apply, the heading is noted as not applicable.